**Code review: the repair loop in `compile_policies`**

The code under review comes from the Python pipeline in the Claude Cookbook guide "Content policy enforcement with Claude", where Claude turns policy prose into a JSON ruleset. The caller writes `compiled, attempts = compile_policies(policies, schema, context_schema)`, and the core of the function follows this pattern:

```python
for round_no in range(max_repair_rounds + 1):
    doc = _parse_json_reply(claude_reply(messages))
    problems = validate_document(doc, schema, context_schema)
    if not problems:
        return doc, attempts
    messages += [assistant(reply), user("Fix ONLY these problems: " + json.dumps(problems))]
```

**The bound.** `range(max_repair_rounds + 1)` allows the first compile, round 0, plus up to `max_repair_rounds` corrections.

**The check.** `validate_document` is static. It compares the ruleset with the extraction schema (fields drawn from the content) and the context schema (placement facts such as `state`). It reports a field that neither schema defines, an enum value outside the allowed set, and a context key used in a rule's `when` condition, which describes the violation and accepts content fields only.

**The repair turn.** The previous reply is appended as an assistant message, followed by a user message that begins "Fix ONLY these problems: " and carries the validator's exact messages as JSON. The request is limited to the listed faults.

**The exit.** The `return` shown runs only when `problems` is empty, so a hallucinated field is caught here and does not travel on to the rule engine.

**What the caller receives.** `compiled` contains `rules`, `derived_fields` and `uncompilable`. `attempts` logs a `round` and its `problems` for every pass, which shows what was repaired along the way.